# Runbook: overnight report sessions, from input files to transcript removal

This runbook covers a nightly job on Claude Managed Agents (beta, header `managed-agents-2026-04-01`). Each session works toward an outcome, meaning a described result that a grader scores against a rubric while the agent revises.

**1. Supply the inputs.** Upload the day's data files and mount them in the session's sandbox. Once mounted, they are available for reading and processing.

**2. Start and watch the run.** Use the session event stream, which carries the events you send and streams responses back. Send `user.define_outcome`, then listen for `span.outcome_evaluation_end`. A `result` of `satisfied` means the session moves to `idle`.

**3. Step in only when needed.** The same stream lets you redirect or interrupt a session mid-run. A `user.message` event directs the work. A `user.interrupt` event pauses the outcome and sets the evaluation's `result` to `interrupted`.

**4. Collect the report.** List files through the Files API with the session ID as `scope_id` and download them by ID. A file can show up a few seconds after the session goes idle, so list again after a short delay if one is missing.

**5. Decide what happens to the transcript.** Finishing an outcome does not remove it. Sessions are stateful resources, and the stored transcript remains until you delete it.

**Data handling note.** Outcomes are not eligible for zero data retention (ZDR). The one exception is self-hosted Managed Agents under Legacy ZDR.